**When a customer sends several messages in a row**

Customers of Lucía's bicycle repair shop type the way people text: a greeting, then the problem, then a question, all before the bot replies. Her nephew, who built the bot on the Claude API, wonders whether he must insert fake replies between those lines so that the speakers take turns.

He doesn't need to. Claude models are trained to operate on alternating `user` and `assistant` conversational turns, and when the `messages` parameter contains consecutive `user` turns, or consecutive `assistant` turns, they are combined into a single turn. These three entries become one `user` turn:

```json
[
  {"role": "user", "content": "Hi!"},
  {"role": "user", "content": "My chain keeps slipping."},
  {"role": "user", "content": "Can I bring it in Friday?"}
]
```

The same `messages` array can go to `POST /v1/messages/count_tokens`, which counts the tokens in a Message without creating it.